The April 2026 retirements on the Claude API covered one model and one beta, and each turned working requests into errors. Claude Haiku 3 (`claude-3-haiku-20240307`) was retired on April 20, 2026, after which every request to it returned an error. The 1M token context window beta was retired for Claude Sonnet 4.5 and Claude Sonnet 4 on April 30, 2026. From that date, requests to those two models returned an error when they exceeded the standard 200k-token context window.